During a cricket match, a live-commentary assistant on Claude Fable 5.2 cannot pause to condense its history. The developer summarizes earlier overs in a background job, swaps the summary in, and keeps the latest turns verbatim. Each swap costs the reasoning in those kept turns.

That loss comes from preserved thinking, which Fable 5.2 has on the Claude API: `thinking` blocks must match the messages before them, and a client-side swap rewrites those messages. Integrations that never change what was already sent (append-only ones) are unaffected.

On-demand compaction, the `compact-2026-09-04` beta, supplies an append-only form for both patterns in use here: background compaction and keep-tail compaction. It is limited to certain models and platforms, so availability needs checking before the design depends on it. Where it is available, it is one more scheme to measure against the current one.